**Q: Can a Claude Code mod register one handler for several events by looping over an array of names?**

No. In the `register` function of a mod's hooks module, `on` attaches a handler to an event, and the event name in every `on` call has to be a string literal:

```javascript
export function register(on) {
  on('tool.call', async ($, e, next) => next(e))
  on('session.start', async ($, e, next) => next(e))
}
```

A variable, or a loop over a list of names, fails with `the event name passed to on() is not a string literal`. A related rule protects the name `on`: declaring a second variable or parameter called `on` inside `register` fails validation with `"on" is declared again (shadowed)`. Both rules let static analysis find every hook. Mods need Claude Code v2.1.287 or later.